**Q: My Managed Agents session runs three threads in parallel. I assume runtime is priced per thread, so ten minutes of overlap counts as thirty?**

No, overlapping time counts once. In Claude Managed Agents (beta), the duration that a session's runtime cost is priced on is `active_seconds`, a field in the `usage` object of the `session.usage` event. It measures the cumulative seconds during which the session had at least one thread in running status. Three threads running over the same ten minutes add 600 seconds, not 1,800. Time when no thread is running adds nothing to the figure. The field is optional and is a double-precision number, so don't parse it as an integer.